Before his design team adds a diagramming connection to Claude, a studio manager wants the full inventory of actions it offers, written out by name. The Whimsical plugin's page in the Claude marketplace lists 24 tools:

```
search, fetch, get_resources, how_to, create_resource,
add_board_content, edit_board, edit_doc, edit_mindmap,
edit_sequence_diagram, edit_flowchart, edit_wireframe,
layout_flowchart, arrange_objects, copy_resource,
move_resource, update_resource, delete_resource,
get_comments, edit_comment, get_history, get_user_view,
send_feedback, upload_attachments
```

Reading down the names, he can see that the Whimsical plugin goes beyond drawing. The list includes tools for searching, for creating, copying, moving and deleting resources, for comments and history, and for uploading attachments. He can hand these names to the team as the plugin's listed tool set.